**So if a subpoena lists a compliance date, I've got until that date to object? I'm checking before I calendar anything from the claude-for-legal triage.**

Don't assume that. The subpoena-triage skill in claude-for-legal's litigation-legal plugin warns that objection deadlines "often run from the EARLIER of the compliance date or a fixed number of days after service." The clock tied to service can therefore control even when the compliance date is later. The word "often" matters too: the skill does not present this as universal. It has Claude research the forum's rule first (FRCP 45 in federal court, the state equivalent elsewhere) to identify the deadline, and it says to confirm currency and the local variant before asserting any rule in writing.